All access to an AWS KMS key for Claude customer-managed encryption keys (CMEK) comes from a key policy prepared beforehand, which gives the customer's AWS account full admin control and gives Anthropic's role the access it needs. That is why the console's **Create key** wizard needs no entries for key administrators, key users or **Other AWS accounts**. The prepared policy overwrites the wizard's default policy entirely, and the place to paste it is the **Edit key policy** step.